# Questions about what happens after an action button is clicked

These answers cover the email-agent demo in Anthropic's `claude-agent-sdk-demos` repository and its TypeScript Actions Specification (v2), where an action is a pre-filled operation that a user triggers from chat with one click.

**Where does the click fall in the lifecycle?**
It is the third of five steps. Before it, the agent creates an action instance (a template plus parameters) and the frontend renders buttons. After it, the backend executes the action and the chat displays the result.

**Which component runs the action?**
The backend's `ActionsManager` does. It finds the action instance, uses `templateId` to load the matching template, and builds an `ActionContext`, the object that gives a handler its full capabilities. With those in hand it calls `handler(params, context)`.

**Is there a record of the run?**
Yes. Once the handler has been called, `ActionsManager` writes the execution to `.logs/actions/`. It then returns the result to the client and injects a result message into the chat session.

**What does the user see?**
A new chat message shows the result, and the UI updates to match.

**How does a handler ask for the inbox to update?**
It includes `refreshInbox: true` in its result. The example handler for archiving old newsletters awaits one archive call per email found and then returns counts along with the flag:

```typescript
let archived = 0;
for (const email of emails) {
  await context.archiveEmail(email.message_id);
  archived++;
}

return {
  success: true,
  message: `Archived ${archived} newsletters older than ${daysOld} days`,
  data: {
    archivedCount: archived,
    daysOld,
    sources: ["TechCrunch", "Morning Brew", "Hacker News"]
  },
  refreshInbox: true
};
```

**What is `data` for?**
It is optional structured output beside the human-readable `message`. Here it holds `archivedCount`, `daysOld` and `sources`.